A developer of a podcast analytics dashboard has deployed a staging copy of her connector and authorization server, and is tempted to paste the production client ID into it. For sign-up with Claude from a connector (beta), this test server, the copy that the listing doesn't use, gets an OAuth app of its own.

In the Claude Console, she creates a separate app with the same client type as the main one, so a confidential client is tested with a confidential client, and she sets it up the same way. Two values differ: the redirect URI is the test server's, and the client ID given to the test server is the test app's. Publishing the test app isn't necessary.